A client's wish for long-lived access differs in kind from the scopes a resource actually demands. The `offline_access` scope expresses only that wish, so placing it in the 401 response of a Model Context Protocol (MCP) server would misstate the resource's needs. The `scope` attribute of the `WWW-Authenticate` header is meant for the access token scope required to reach the requested resource, per Section 5.3.1 of OAuth 2.1. That is the rationale given in SEP-2207 (2026-02-04) for not requiring it there; the finalized proposal defers to the MCP specification in force.